Set Workspace Rate Limits isn't all-or-nothing once a request clears validation. This Claude Platform Rate Limits API endpoint applies the `limits` entries one at a time, and if one fails, it returns an error while the earlier entries stay applied. Sending the identical request again is safe, because each entry sets or clears an absolute value. The resend does replace any change someone else made in between to the limiter types it names.